Halting a linked customer's usage at a particular amount, in the Claude Platform OAuth linked billing beta, is handled by spend caps that belong to the customer. An app owner shouldn't build that cutoff by watching numbers in the Claude Console. Those numbers lag: they update roughly hourly, and a few hours can pass before a request is counted. The lagging figures are the ones on the Console's User profiles page.